**Q: Claude gave me a funder list with links and deadlines. Since it's cited, can I put the dates straight on our calendar?**

Verify them first. With results from the `/funder-and-grant-research` skill in Claude for Nonprofits, used in Claude Cowork, follow the source link for each funder and make sure that Claude's summary matches the funder's website. Remove any funder that doesn't match. Confirm every deadline on the funder's website before you plan around it, because deadlines and priorities change. Then go through the details Claude said it couldn't confirm, such as a deadline or a grant amount. If a detail isn't on the website, ask the funder about it.